**What GetMemoryVersion adds beyond the list view**

GetMemoryVersion, part of Claude Managed Agents (beta), reads one memory version, meaning one immutable `memver_...` snapshot of a change to a memory. Its response has every field found in a ListMemoryVersions entry and adds the version's full `content`. The path takes the store ID and the version ID:

```http
GET /v1/memory_stores/{memory_store_id}/memory_versions/{version_id}
anthropic-version: 2026-10-21
anthropic-beta: agent-memory-2026-07-22
x-api-key: <key>
```